Building accounts for a small booking app, Lucía has to decide how errors are reported. A malformed address at sign-up and a failed sign-in feel like different problems, and she is unsure whether "no such user" and "wrong password" need separate messages.

The sample authentication tests in Anthropic's guide "Scaling agentic coding across your organization" show one arrangement. Invalid registration input is expected to raise `ValidationError`: a bad email format with "Invalid email format", and a weak password with "Password must be at least 8 characters". A failed login is expected to raise `AuthenticationError`, and the message is the same "Invalid credentials" whether the email is unknown or the password is wrong. The unknown-email test reads:

```python
with patch.object(auth_system.db, 'get_user_by_email', return_value=None):
    with pytest.raises(AuthenticationError) as exc_info:
        auth_system.login("nonexistent@example.com", "any_password")
    assert "Invalid credentials" in str(exc_info.value)
```

The wrong-password test stubs `_verify_password` to return `False` and makes the identical assertion.